"Can I get these in a browser?" asks the operations lead at a ski resort. She has to approve the guest messages chosen to test the resort's Claude-powered lift-pass assistant, and the messages came out of chat logs. The developer's first idea is a small HTML template.

In the Claude API skill's build-eval workflow (`/claude-api build-eval`), exactly one HTML surface is meant for test-case text: the report builder, which produces `report.html`. It escapes, sanitizes and sandboxes the text. A template written on the spot would interpolate untrusted log content, and a `<script>` inside a guest message could execute on her machine.

That leaves two safe routes. If the cases are already in the workflow's results row shape, the developer runs the report builder and sends her `report.html`. If they are not, she reads them in a markdown file.